Take the nine models that show progress updates on the Claude API, remove Claude Mythos 5.2 and Claude Mythos 5.1, and seven remain. They are Claude Sonnet 5.5 and 5.6, Claude Opus 5.5 and 5.6, and Claude Fable 5, 5.1 and 5.2. That set of seven is what Claude Platform on AWS lists for the feature, which displays Claude's notes between tool calls and is in beta on the Messages API there.